The statement-extract component of Claude for Financial Advisors, a Claude Cowork plugin for financial professionals, reads one account statement, export, or screenshot. It returns the accounts and holdings found there as a normalized record. Every field that cannot be read is marked in that record rather than guessed, and computed figures are marked as well.